A mobile QA assistant runs app tests on a device farm using async tools. Its developer planned to add the wait tool mid-conversation, once the first slow test had started, but that request fails with a 400.

The conversation runs on a Messages API message thread (beta, header `message-threads-2026-08-12`), where the server stores earlier turns. A continue request can't send `tools` or `system`, and even `null` is a 400. The wait tool therefore has to be declared on the create request:

```python
reply = client.beta.messages.create(
    model="claude-opus-5-6", max_tokens=16000,
    system=SYSTEM,
    tools=TOOLS,  # your tools, including the wait tool
    messages=messages,
    thread={"type": "create"},
    betas=["message-threads-2026-08-12"],
)
```

This Python call opens the thread. Later requests use `thread={"type": "continue", "previous_message_id": reply.id}`, send only the new messages, and leave `tools` out.